Keeping staff and volunteers on food, instead of sorting everything that arrived, required knowing which mixed-load items justified in-house sorting. Claude supplied that answer by parsing exports from an older inventory system. Items that didn't make the cut were sent on to other agencies in pallet-size cartons. The warehouse where this happened belongs to Montgomery County Food Bank in Texas, as described in a Claude customer case study.